"Work harder on this" appears three times in the system prompt of a carpentry-estimating agent, added by a developer who could find no other way to get more thorough material lists. The agent runs on Claude Managed Agents, where an agent is a saved, versioned configuration created with `POST /v1/agents`, and its `model` field holds only the string `"claude-opus-5-6"`.

Managed Agents has a real setting for this: the effort level. A bare string has no room for it, so `model` is passed as an object, with the model ID in `id` and the level in `effort`:

```json
{
  "name": "Carpentry estimator",
  "model": {"id": "claude-opus-5-6", "effort": "high"}
}
```

The level strings are `low`, `medium`, `high`, `xhigh` and `max`. One exception matters later: a session that overrides `model` replaces this whole object, and the agent's `effort` is not carried into that session.